**I thought Claude Science reviewed every analysis automatically, but nothing happens after mine finish. What am I missing?**

Auto-review, which has Claude check its work after an analysis in which it ran code, is off by default. To enable it, go to claude.ai/science and turn on **Auto-review**. You can also switch it on or off from **Reviewer settings**, the icon beside **Review** in the chat's activity panel. On Team and Enterprise plans, an Owner must allow auto-review first.

Turning it on draws down your usage faster, including usage credits. If you leave it off, or you don't have access to it, you can still run the Reviewer on demand.